**`prefix_diff.py` output: `messages[2..14] replaced by 1 message(s)`. Which part of my code does that point to?**

It points to your summarizer. The line describes the preserved-thinking break `compaction_summary`, kind `blocks_replaced`: older turns were swapped in place for a shorter summary while the tail stayed intact, so the tail's `thinking` blocks no longer follow the history they were produced after. Search for `summarize(messages[:-k])` combined with `messages[-k:]`.

Don't expect the Claude API's diagnosis header to use that word every time. Depending on how much was removed, the same code path can be labeled `tail_kept`, `compaction_summary` or `unknown`. Identify it by the kind (`blocks_removed` or `blocks_replaced`) together with the attribution lines.